**`httpx2.ConnectTimeout` on request one and on request two**

`httpx2.ConnectTimeout`, like `httpx2.ConnectError`, has a different result on each request in Anthropic's Python refresh sample for Linked billing (Claude Platform OAuth, beta). On the first request the refresh token was never sent, so the hold (a stored flag blocking further sends) is lifted and the exception is re-raised. On the second request the hold stays and `RefreshOnHoldError` is raised, since the first request might have worked.

```python
except (httpx2.ConnectError, httpx2.ConnectTimeout):  # first request
    save_tokens(connection_id, tokens)
    raise
...
except httpx2.TransportError:  # second request
    raise hold_error(connection_id, "Two refreshes got no answer.") from None
```